**Q: I'm new to MCP. When a server asks my client to run a prompt through an LLM, what does an ordinary text reply look like?**

That feature is called sampling in the Model Context Protocol (MCP). The server sends `sampling/createMessage`, and the client returns a `CreateMessageResult`. In schema version 2026-07-28, a plain text reply looks like this:

```json
{
  "role": "assistant",
  "content": {
    "type": "text",
    "text": "The capital of France is Paris."
  },
  "model": "claude-3-sonnet-20240307",
  "stopReason": "endTurn"
}
```

`model` names the model that generated the message, and `"endTurn"` marks the natural end of the assistant's turn. A final answer that follows tool use takes the same shape: a text block with `stopReason` set to `"endTurn"`. Be aware that `CreateMessageResult` is deprecated as of protocol version 2026-07-28 (SEP-2577), though it remains in the specification for at least twelve months.